Contextual embeddings add a short Claude-generated context to each chunk before it is embedded. The Claude Cookbook contextual retrieval guide (September 13, 2024) evaluated the technique on 248 queries over codebases using Pass@k, which checks whether the correct "golden" result appears among the first k retrieved. With no keyword search or reranking added, it scored 88.12% at Pass@5, 92.34% at Pass@10 and 94.29% at Pass@20. The Pass@10 baseline had been about 87%.